**`list_email_threads`**

`list_email_threads` is the Zoom Mail API operation that lists the email threads from a mailbox. It is a `GET` request, and the mailbox is given by the `{email}` segment of the path. The operation belongs to the Threads tag in the Mail endpoint reference of the Zoom plugin for Claude (anthropics/knowledge-work-plugins), a file that mirrors the official Zoom API Hub OpenAPI document for Mail.

```
GET /emails/mailboxes/{email}/threads
```